Both `/memories/draft.txt` and `/memories/final.txt` exist, and Claude asks to move the first onto the second. An application implementing the Claude API memory tool should keep `final.txt` as it is and answer `Error: The destination /memories/final.txt already exists`. If `draft.txt` had been the one absent, the recommended answer would be `Error: The path /memories/draft.txt does not exist`. To mark either reply as a failure, set `is_error` to `true` on the `tool_result` block. These are the failures of the `rename` command, whose source field is `old_path` and whose destination field is `new_path`.